`.worktreeinclude`, a file in the project root, holds one pattern per line naming gitignored files for Claude Code to copy into each git worktree it creates. This example brings over two env files and a secrets config:

```text
.env
.env.local
config/secrets.json
```

Patterns follow `.gitignore` syntax, and each matching file is copied only when it's also gitignored.